Unify, the Claude marketplace plugin for finding, enriching and sequencing prospects, includes four tools named for object records. They cover creating a record, getting one, finding a unique one, and deleting one. On the plugin's listing the four record tools are written as follows:

```
create_object_record
get_object_record
find_unique_object_record
delete_object_record
```